**Questions and answers for newcomers to Claude Managed Agents**

These answers follow the example bank of the launch-your-agent skill, a list of official Anthropic examples for Claude Managed Agents (CMA) collected on 2026-06-14.

*What do "brain" and "hands" mean?*
The terms come from Anthropic's engineering post "Scaling Managed Agents: decoupling the brain from the hands". As the bank summarizes it, the model plus its harness make up the brain, the sandbox serves as the hands, and a persistent event log is the session.

*Which tutorial comes first?*
The bank labels CMA_iterate_fix_failing_tests "The entry point." Working on a failing test suite in a do→observe→fix loop, the reader meets agents, environments and sessions, as well as file mounts and the streaming event loop.

*What does the quickstart build?*
Its default agent is a coding assistant, which writes code, runs that code and verifies the output file.

*Is there an example that turns data into a report?*
The data_analyst_agent cookbook does this. A CSV goes in, and a narrative HTML report with charts comes out, made with pandas and plotly. It shows environment `packages`, file mounting, streaming and artifact retrieval.

*Is there one where the deliverable gets graded?*
According to the bank, the Outcomes docs page follows a financial analyst building a DCF (discounted cash flow) model in .xlsx, with the spreadsheet graded against a rubric. The Skills page uses the same analyst for the `xlsx` skill.